The Enterprise Search plugin in Anthropic's anthropics/knowledge-work-plugins repository works with any MCP-connected source. To add one, put its MCP server configuration in `.mcp.json` and authenticate if required. Subsequent searches include it automatically, because the plugin's search and digest commands detect new sources from the tools that are available. The steps are described in the plugin's source-management skill.